Priya maintains an internal tool for a sales team, and a rep has asked for a way to change a rule that sorts incoming mail automatically. Before writing code, she wants to know which calls exist for these rules.

The Zoom Mail API reference in the Zoom plugin's rest-api skill (anthropics/knowledge-work-plugins) groups them under the tag Settings.Filters. It lists four operations: list, create, get and delete email filters. All four sit under `/emails/mailboxes/{email}/settings/filters`, relative to the base URL `https://api.zoom.us/v2`.

No update operation for filters appears in that inventory, which mirrors Zoom's official API Hub OpenAPI document. Priya therefore has no listed call for editing a filter in place, and she plans her feature around the four that are listed. Scopes are defined per operation, so she checks each API Hub operation page before implementing.